**Thinking I'll move everyone to custom roles now and sort out group assignments next week. Any harm?**

Yes. On Claude Enterprise, a user migrated to custom roles without actually having a role loses access to every feature that custom roles control. That loss lasts until the user gets a role or an admin switches them back to their previous role. Reverse your order: configure the roles first, confirm that every user you plan to migrate is in a group that has a role assigned, and migrate only then. For anyone already stranded, either get them a role through their group or restore their earlier role.